**Our team treats packaging as the finish line for a skill. Isn't that where the skill-creator process ends?**

It goes one step further. The skill-creator guide, kept in the skill-development skill of the plugin-dev plugin in Anthropic's `anthropics/claude-plugins-official` repository, follows Step 5, "Packaging a Skill", with Step 6, "Iterate". The guide says that users may request improvements after testing the skill. It notes that these requests often arrive right after someone has used the skill, while they have fresh context of how it performed.